Before recommending a loan to a distributor, a lender asks what the company owned and owed at year end, and whether the figures in the deal workbook add up.

Tab 3, Balance Sheet, answers this in workbooks built with the datapack-builder skill from the Investment Banking plugin in Anthropic's financial-services GitHub repository. It shows financial position at period end in five groups:

- current assets: cash, AR (accounts receivable), inventory, prepaid, other
- long-term assets: PP&E (property, plant and equipment), intangibles, goodwill, other
- current liabilities: AP (accounts payable), accrued expenses, current portion of debt, other
- long-term liabilities: long-term debt, deferred taxes, other
- shareholders' equity: common stock, retained earnings, other

The skill tells Claude to verify that Assets = Liabilities + Equity and to include a working capital calculation on this tab. Dates are labeled consistently, with single underlines above major subtotals and double underlines for final totals.